A privacy counsel has just logged a new policy shortfall that belongs to a colleague. He wants that colleague told promptly, but he doesn't want a message leaving under his watch that he hasn't read.

In Anthropic's claude-for-legal repository, the regulatory-legal plugin's gap-surfacer skill has Claude notify a gap's owner after ingesting the gap into `gap-tracker.yaml`. Two conditions apply: Slack MCP must be available, and the entry's `owner_slack` field must be set. Even then, Claude previews the Slack DM to the user and waits for an explicit yes before sending. The skill's reason is that auto-sending could deliver possibly wrong content to people who have no way to check it. After the send, Claude updates the entry:

```yaml
notified: true
```

When Slack MCP is not available, the status report notes that the owner notification was not sent and flags it for manual follow-up.